A hospital network's tooling lead, Ngozi, rolls out a code-review plugin to every Claude Code user and asks whether someone's personal mod could block it from loading or trim it down.

Claude Code's built-in sec-default mod decides this at the `plugin.register` event. A plugin whose id managed settings turn on in `enabledPlugins` or list in `prependPlugins` or `appendPlugins`, or one marked `requiredByOrganization`, continues past the user tier, where personally installed plugins run. A person's mod cannot refuse or narrow it, while the organization's prepended and appended mods still judge it. A refusal refuses the whole plugin.

There is a limit to what borrowing the name achieves: a namesake under the organization's id only escapes the person's own judges, and the `allowManagedModsOnly` option still keeps out its module. Plugins in `prepend`, `append` and `builtin` always pass.